# Design note: scripted `claude -p` jobs that depend on organization-provided MCP servers

**Context.** A team runs non-interactive `claude -p` jobs on freshly created machines. The jobs call a search server that the organization provides through `managedMcpServers`, the managed setting that supplies remote MCP servers to every user of Claude Code v2.1.259 or later.

**Problem.** With delivery through server-managed settings, a new machine has no cached settings on its first launch. An interactive session tolerates this, because it connects the provided servers as soon as the settings arrive. A `claude -p` run that started earlier can reach its end without them.

**Option 1: gateway sign-in.** `managedMcpServers` can be listed in a Claude apps gateway policy. Under gateway sign-in, Claude Code has the policy loaded before the session starts. Provided servers are then not skipped on a first launch, and they are not delayed by the confirmation that server-managed settings require on machines with a cache.

If the gateway policy is added next to another admin source, check which one supplies the servers. Claude Code's default is to take them from a single source chosen by rank, and getting the servers from all admin sources requires merging the sources.

**Option 2: pass the server with `--mcp-config`.** This route stays subject to policy. `allowedMcpServers` and `deniedMcpServers` both filter servers passed with that flag, apart from in-process `type: "sdk"` entries. Provided servers skip the allowlist, but when `managed-mcp.json` is not deployed, a same-named server passed with `--mcp-config` replaces the provided one for that run and is checked against `allowedMcpServers`. The `--strict-mcp-config` flag bypasses neither list, and without `managed-mcp.json` it also leaves the provided servers out.

**Decision.** Option 1, because it addresses the first-launch timing directly.